Part 3 of Anthropic's Ship Your First Managed Agent workshop adds memory stores. From the prompt "give it memory", Claude Code creates two stores and mounts both into the session. Team history is read-only and seeded from `memory-seed/`. The agent's notebook is read-write and empty to start. Memory attaches when a session is created, so the participant has to start a new session to use it.